Wen runs a small analytics team and has a script that finishes a report each morning. He wants it to post a line in a Zoom channel under his own name, and he needs the exact request and permissions.

The `build-zoom-team-chat-app` skill in the Zoom plugin for Claude gives both. To send a message as a user with the Zoom Team Chat API, the app calls `POST https://api.zoom.us/v2/chat/users/me/messages`. The skill lists two scopes for this API: `chat_message:write` and `chat_channel:read`. The access token comes from User OAuth (the `authorization_code` flow).

```javascript
const response = await fetch('https://api.zoom.us/v2/chat/users/me/messages', {
  method: 'POST',
  headers: {
    'Authorization': `Bearer ${accessToken}`,
    'Content-Type': 'application/json'
  },
  body: JSON.stringify({
    message: 'The morning report is ready.',
    to_channel: 'CHANNEL_ID'
  })
});
```

Wen replaces `CHANNEL_ID` with his team's channel, and the message appears as sent by the authenticated user.